Hours into a session, a genealogy research agent built in .NET is carrying dozens of old archive lookups in its conversation, and the developer has written a loop that deletes them by hand. Context editing, a beta feature of the Claude API C# SDK, provides an edit type for clearing tool uses. It is sent through `client.Beta.Messages.*` with `Anthropic.Models.Beta.Messages` types:

```csharp
Betas = ["context-management-2025-06-27"],
ContextManagement = new BetaContextManagementConfig
{
    Edits = [new BetaClearToolUses20250919Edit
    {
        Trigger = new BetaInputTokensTrigger(30000),
        Keep = new BetaToolUsesKeep(3),
        ClearAtLeast = new BetaInputTokensClearAtLeast(5000)
    }]
},
```

`Trigger` and `ClearAtLeast` are given in input tokens, and `Keep` is a count of tool uses. All three settings are optional and can be left out. The beta flag is easy to mix up: `BetaClearToolUses20250919Edit` needs `context-management-2025-06-27`, whereas `compact-2026-01-12` is the flag for a different edit, `BetaCompact20260112Edit`.